**I'm new to this. Our team reaches Claude through Google Cloud, and a sister team uses Microsoft Foundry. Do we lose any models if we want slow tools to run in the background?**

On Google Cloud you lose none. The feature is async tools on the Messages API, and Claude Models on Google Cloud, Anthropic managed or Google managed, supports it on the same 14 models as the Claude API. Microsoft Foundry (hosted on Anthropic) matches too. Those models are Claude Fable 5.2, 5.1 and 5; Claude Mythos 5.2, 5.1 and 5; Claude Opus 5.6, 5.5, 5 and 4.8; Claude Sonnet 5.6, 5.5 and 5; and Claude Haiku 5.5.

Your sister team should confirm its hosting, because Microsoft Foundry (hosted on Azure) supports async tools on only seven models.